Only one workload identity should be able to satisfy a Claude federation rule that grants `org:admin`. For GitHub Actions, that means naming a protected branch, as in `repo:my-org/my-repo:ref:refs/heads/main`. A value written without a final `*` is compared exactly. Ending it with the wildcard, as `repo:my-org/my-repo:*` does, lets in `pull_request` runs from forks too, which puts an admin token within reach of whoever can open a pull request there. The Workload Identity Federation field that holds this value is `subject_prefix`.